People who run Claude Code through Amazon Bedrock, Google Cloud, or Microsoft Foundry gained access to the guided setup that teaches auto mode about their environment. Anthropic reported the change in its Claude changelog, under the heading "/auto-mode-setup is now supported on Amazon Bedrock, Google Cloud, and Microsoft Foundry". The command that starts this setup in a session is `/auto-mode-setup`.